Priya, a systems administrator, planned to save a step by launching her secret-copying script from the same systemd unit that starts Claude Code's self-hosted Agent Proxy. The script fetches values from a secret manager that the proxy can't read itself and writes them to files.

The script shouldn't run from the proxy's unit. It must be owned by root and run from its own root service: once at boot, before the proxy starts, and after that on a timer. Priya also needs to pick the timer's interval with care, because a value that has been rotated out or revoked can remain in use for up to one interval. It can last longer while fetches keep failing for a reason that means "try again later", such as a timeout, since the script keeps the last file in that case.